Oleksandr is rebuilding the server that hands out per-user settings to his company's Claude Desktop on 3P installs. During the work he wants test machines to stop contacting it. His plan was to delete the address from the configuration and paste it back afterwards.

There is a switch for this. `bootstrapEnabled` ("Use bootstrap config", a boolean, since version 1.10628.0) defaults to `true`, which makes the app fetch and apply settings from the bootstrap config URL at launch. Turning it off keeps the URL saved but skips the fetch:

```json
{
  "bootstrapEnabled": false,
  "bootstrapUrl": "https://config.example.com/bootstrap"
}
```

When the server is ready, he sets it back to `true`. He has to make the change in an MDM profile or the local configuration file, because the app ignores `bootstrapEnabled` in a bootstrap server's response and the Admin Console does not offer it.